# Worked example: four obstacles in one workshop session

Priya clones Anthropic's Agent SDK workshop, a set of Python agents built on the Claude Agent SDK, and meets four problems in a row.

**A SyntaxError in `agent.py`.** She has not edited the file, so she checks her interpreter with `python --version` and sees 3.9. The SDK writes union types as `X | Y`, a syntax that requires Python 3.10 or later. Her laptop has several versions installed, so she invokes `python3.11` by name.

**"ANTHROPIC_API_KEY is not set".** Her `.env` file, which stores the API key, exists in the right place. It contains this line:

```
ANTHROPIC_API_KEY="sk-ant-..."
```

The quotes are the fault. The line has to match the exact form below, and she also checks that no trailing spaces follow the key:

```
ANTHROPIC_API_KEY=sk-ant-...
```

**"memory_store.json: Permission denied".** Priya had cloned into a read-only location. That matters because the workshop's memory system writes `memory_store.json` into the directory that holds the code. She goes to the repo root and grants herself write access:

```bash
chmod -R u+w .
```

**An edit to `config.py` that changes nothing.** With the demo finally running, she changes a setting, saves the file and sends another message. The agent acts as before. The workshop loads its config a single time at startup and has no hot reload, so the running process still holds the old values. She presses Ctrl-C and relaunches:

```bash
./workshop demo
```

The restarted agent picks up the new setting, and she restarts the same way after each later config change.